A new custom role for interns has just been created in a logistics company's Claude Enterprise organization. Wei, who looks after the account, wants the skills and plugins that interns upload or edit for themselves to be checked for misuse, but he can't remember where the per-role switch is.

The setting is a capability on the role. Wei goes to **Organization settings > Roles** (claude.ai/admin-settings/roles), opens the intern role, and selects its **Capabilities** tab. There he turns **Skill and plugin security scanning** on. The same switch turns it off. If he leaves it off and an intern has no other custom role with the capability, that intern's own uploads and edits aren't scanned, even when shared with other people.